**Our Cloudinary library is organized in folders, and I assumed the Claude connector only handles single assets, so folder housekeeping wouldn't be covered. True?**

That assumption is mistaken. The Cloudinary connector listed in the Claude marketplace includes four folder tools: `create-folder`, `move-folder`, `delete-folder` and `search-folders`. By their names, they cover making a folder, moving one, removing one and searching for folders. They sit beside the tools for assets, such as `upload-asset` and `delete-asset`, and `search-folders` is a different tool from the asset search tool `search-assets`.